# Timeline: sessions scheduled for Code with Claude: Extended Tokyo, 11 June 2026

Anthropic's schedule for Code with Claude: Extended Tokyo spread the day across three tracks: the Founder stage, the Builder stage and Workshops. The workshops below were 45-minute sessions led by Anthropic staff, and the stage sessions below were 30 minutes long.

- **10:00–10:30, Founder stage:** "Building AI-native across industries with NTT, Mizuho and Mercari."
- **10:00–10:30, Builder stage:** "What happens when domain experts can finally build," with Jason Tangen of the University of Queensland.
- **10:00–10:45, Workshop:** "How we Claude Code."
- **11:00–11:45, Workshop:** "Ship your first Managed Agent."
- **11:30–12:00, Builder stage:** "How to integrate Claude into your daily life," presented in Japanese.
- **12:00–12:45, Workshop:** "Agents that remember."
- **13:15–13:45, Founder stage:** "The last mile is the spec," from Tsukumo Labs Inc., presented in Japanese.
- **13:15–13:45, Builder stage:** "Same model, three different worlds: Japan, India, Australia."
- **14:00–14:30, Founder stage:** "Code less, query more with sub-agents and data," from primeNumber Inc., presented in Japanese.
- **15:00–15:45, Workshop:** "Agent Battle: Mine the most diamonds in 45 minutes."
- **15:30–16:00, Founder stage:** "Rewriting Bun in Rust," by Jarred Sumner of Anthropic.

The tracks overlapped: three sessions were set to start at 10:00, one in each track. Three of the sessions listed here were marked as presented in Japanese, two on the Founder stage and one on the Builder stage.